**Welcome note for an engineer taking over Claude Tag plugin automation**

You're inheriting the scripts that decide which plugins Claude loads in Slack, so here is the background.

Claude Tag uses Bundles. A Bundle is attached to Slack channels and workspaces, and it gives Claude tools in those places. It can also load plugins into Claude's sessions, and each plugin contributes components such as skills, hooks, and MCP servers. We manage those plugins so that Claude has every team's own workflows when that team works with it in Slack.

Our scripts call the Claude Tag API, which lets our own systems read, add, and remove a Bundle's plugins. The API is in beta, its beta header is `experimental-claude-tag-2026-10-21`, and only Claude Enterprise organizations can use it.

Three jobs suit this API:

1. Holding the list of plugins that Claude should load in Slack under version control.
2. Handing a plugin to a team from a pipeline.
3. Making a plugin stop loading in Slack.

Before anything runs, confirm that the Claude Tag API prerequisites are met and find the ID of the Bundle that you're working on, which starts with `capp_`. You also need an Enterprise Admin API key in the `ANTHROPIC_API_KEY` environment variable, with these scopes:

| Scope | What it lets you do |
|---|---|
| `read:claude_tag` | Read a Bundle's plugins |
| `write:claude_tag` | Change a Bundle's plugins |
| `read:plugins` | Find our organization's plugin IDs |

Be careful about who holds the key, because `write:claude_tag` by itself is enough to add a plugin, and therefore code, to Claude's sessions.